Deployment of a Claude Enterprise MCP tunnel release is allowed only after the chart and both images each pass a signature check and a provenance check. Fewer than three `Verified` lines from the loop below means the release isn't deployed. The tool is cosign, version 3 or later, and the digests come from the MCP tunnel releases page.

```bash
(
  set -- \
    --certificate-identity-regexp '^https://github\.com/anthropics/(mcp-gateway|tunnel)/\.github/workflows/publish\.yml@refs/heads/main$' \
    --certificate-oidc-issuer https://token.actions.githubusercontent.com
  for REF in \
    us-docker.pkg.dev/anthropic-public-registry/charts/tunnel@<chart-digest> \
    us-docker.pkg.dev/anthropic-public-registry/images/tunnel-gateway@<gateway-digest> \
    us-docker.pkg.dev/anthropic-public-registry/images/tunnel-client@<client-digest>
  do
    cosign verify "$@" "$REF" > /dev/null &&
      cosign verify-attestation --type slsaprovenance1 "$@" "$REF" > /dev/null &&
      echo "Verified $REF" || exit 1
  done
)
```